**So I want to try outcomes in Claude Managed Agents, but I'm staring at a blank page for the rubric. I know a good report when I see one, I just can't list why. Any way to get started?**

Start from a report that you already consider good. A rubric, the markdown list of criteria that the grader scores the agent's artifact against, is required for an outcome in Claude Managed Agents (beta, header `managed-agents-2026-04-01`), and an example can help you draft it:

1. Give Claude a known-good artifact.
2. Ask it to analyze what makes that content good.
3. Turn the analysis into a rubric.

This route often produces better results than writing criteria with no example to begin from. While converting the analysis, phrase each criterion so it is explicit and gradeable.